Opening moves need little commentary, but a tangled endgame deserves real analysis. For that reason a chess-coaching app raises and lowers the top-level effort setting on its Claude API requests as a game review goes along. Effort is a tradeoff setting that exchanges capability for seconds.

The review is one long conversation with prompt caching on, and that is where the approach can backfire. Top-level effort is a request setting, and changing it mid-conversation can restart the prompt cache. The turn that switches effort may then pay to reprocess the prefix, which adds to the wait for the first token.

Per-message effort is the append-only alternative. The top-level configuration stays constant for the whole review, and the different effort level is attached to the message that needs it. The developer should still run the eval, since effort affects answer quality, and check usage for cache reads.